Every merge at Kwame's payments startup needs one approval. He plans to move Claude's pull request fixing onto the company's own runners, where a GitHub token is readable in the session, and he assumes Claude still couldn't supply that approval.

That assumption doesn't carry over. PR Steward, which pushes commits to address review feedback and attempts to fix failing checks, has limits on approvals and merges, but they are described for Anthropic-hosted sessions only. In a self-hosted environment, Claude can reach GitHub directly with any GitHub credential that a session can read. Anthropic's service can't refuse an approval made that way, and GitHub can count it toward the approvals that Kwame requires.

Before he selects the self-hosted environment for PR Steward, Kwame has to weigh which GitHub credentials its sessions can read. He also keeps the runner's git identity off the ruleset's bypass list.